**At `low` effort I can shrink `max_tokens` to barely fit the answer, correct?**

*My thinking: Claude Haiku 5.5, two-sentence summaries, so a tiny cap should do.*

Don't size it that tightly. When you run Claude Haiku 5.5 at `low` effort on the Claude API, `max_tokens` should still leave room for thinking. A request for a two-sentence summary can set it to 1024, as in this Python call:

```python
client = anthropic.Anthropic()

message = client.messages.create(
    model="claude-haiku-5-5",
    max_tokens=1024,
    output_config={"effort": "low"},
    messages=[{"role": "user", "content": "Summarize this review in 2 sentences: [review text]"}],
)
```

The prompt's "2 sentences" is what asks for brevity. `max_tokens` is a hard ceiling, and the API cuts off a response that reaches it, possibly in the middle of a word.